Access Transparency produces a record when Anthropic personnel access your data, for everything within its coverage. One limit matters to organizations using Enterprise Frontier Safeguards (EFS), Anthropic's beta Zero Data Retention offering for Claude. EFS writes data to customer-owned storage, meaning a bucket in your own cloud account, and on Claude Platform (the Claude API, set up in the Claude Console) Access Transparency holds no record for data kept there.